**`act.email` and `account_email` are optional**

`act.email` and `account_email` are the two email claims in a Claude Code session token, and neither is guaranteed, even when a user created the session. Anthropic records them at session creation only if the creating request's credentials carry an email. A session dispatched from the CLI can have neither. Services that verify tokens from self-hosted environments, in public beta on Team and Enterprise plans, should key identity on `act.sub` or `ccr:account_id` instead.